**Which self-hosted Claude Managed Agents endpoints need `self-hosted-2026-12-01`, and when do I start sending it? We're still on 0.17.0.**

Release 0.20.0 put four reads under `/cma-server/` behind that beta:

- `sessions/{id}/sandbox`
- `sessions/{id}/egress`
- `environments/{id}/sandbox_options`
- `admin/model_requests/{message_id}`

Each returns a `400` error unless the `anthropic-beta` header includes the value:

```http
anthropic-beta: self-hosted-2026-12-01
```

Add it to the header of each request to those routes, and keep it out of your client's defaults. Timing depends on your current release. Deployments on 0.17.0 or earlier, like yours, add the value after the upgrade rather than before it.